# Code review: a script that tags a Managed Agents session

The script under review calls Update Session, a beta Managed Agents endpoint of the Claude API, with this body:

```json
{
  "title": "",
  "metadata": {"stage": ""},
  "vault_ids": ["vlt_011CZkZDLs7fYzm1hXNPeRjv"]
}
```

**Comment 1, `vault_ids`.** Delete this line. The parameter, a list of `vlt_*` vault IDs to attach, exists only as a reservation for future use. Setting it gets the request rejected.

**Comment 2, `title`.** An empty string is too short. The session title is a string of 1 to 500 characters, or null, and the field is optional.

**Comment 3, `metadata`.** The commit message says the goal is to remove the `stage` key. An empty string is still a string, and setting a key to a string upserts it (inserts or updates it). Deletion takes `"stage": null`. Since `metadata` is a patch, only the keys being changed belong in the request, and dropping the field altogether leaves existing metadata untouched.

**Comment 4, headers.** The optional headers of this endpoint are `anthropic-version`, `anthropic-beta` and `anthropic-workspace-id`. The first and last are strings, and `anthropic-beta` is an array of beta values. I suggest sending the version and beta values shown below.

For the renaming part, start from this call:

```bash
curl https://api.anthropic.com/v1/sessions/$SESSION_ID \
    -H 'Content-Type: application/json' \
    -H 'anthropic-version: 2026-10-21' \
    -H 'anthropic-beta: managed-agents-2026-04-01' \
    -H "Authorization: Bearer $ANTHROPIC_API_KEY" \
    -d '{"title": "Order #1234 inquiry"}'
```

To delete the key in the same request, use this body instead:

```json
{"title": "Order #1234 inquiry", "metadata": {"stage": null}}
```